Nobody on the team behind a crossword-clue generator can remember which Google account a long string of digits belongs to, so they keep a spreadsheet mapping numbers to names. Their Cloud Functions job is admitted to the Claude API on that number alone.

The job uses Workload Identity Federation (WIF), in which a federation rule checks the claims of a Google identity token. That rule should carry `claims.email` alongside `claims.sub`. Both must then match: the stable numeric ID and the readable service account address.

```json
"claims": {
  "sub": "104892101234567890123",
  "email": "inference-worker@my-project.iam.gserviceaccount.com"
}
```

The email supplements `sub` and doesn't replace it, since an address can return on a recreated account while Google never reuses the ID. The function must request its token from the metadata server with `format=full`. A missing `email` claim is the most common Google Cloud-side cause of a failed exchange.